Omar is modelling database tables for events about the outside sources connected to Claude projects. He gave all of them one strict schema, and disconnect events keep failing validation for missing columns.

The three sync source activities in the Compliance API feed (`GET /v1/compliance/activities`) do not have identical fields. A sync source is a source connected to a Claude project's knowledge base.

| Activity type | `resource_descriptor` | `config_changed` |
|---|---|---|
| `claude_project_sync_source_created` | optional | absent |
| `claude_project_sync_source_updated` | optional | optional |
| `claude_project_sync_source_deleted` | absent | absent |

`resource_descriptor` is a string or null, and `config_changed` is a boolean or null. Because both are optional even where they exist, Omar makes the two columns nullable. To describe a disconnected source, he looks up earlier activities that share its `claude_project_sync_source_id`, which may include a descriptor.